**Q: We wrote our own screenshot and click tools for Claude instead of using the built-in computer tool. I assume Anthropic's prompt injection classifiers still cover our requests?**

They did not as of May 13, 2026. Anthropic's article of that date, "Best practices for computer and browser use with Claude", says the built-in classifiers, which screen content for planted malicious instructions, don't currently run on requests that use custom tool definitions instead of the official `computer_20251124` tool type. Defining your own screenshot and click tools is the example it gives. Anthropic said it was actively exploring how to extend the protection to custom computer use and browser use implementations. It invited interested developers to fill out its Prompt Injection Classifiers Interest Form and said it would follow up as the capability became available.